**Cropping, effects and video trimming through Claude**

Removing a background, applying generative fill, trimming a video or adding an overlay can each be requested from Claude in plain language by users of the Cloudinary plugin. The same is true of choosing a resize or crop mode and of optimizing format and quality. These operations, among others, are handled by the plugin's transformations skill, which produces and validates the matching Cloudinary delivery URL.